# Decision guide: raw stream events or the SDK's final message?

A developer who drives Resumable Messages (beta) without the SDK's automatic resuming takes on a simple contract: make one request that enables the feature, then return the resumption token from every paused response until the turn is over. The token lets Claude continue a long turn in another request. Every one of these requests should be streamed, like any long request, which leaves a choice about how to read the result.

**Choose the SDK's final message if you use an SDK.** It has the same fields as a non-streamed response, so you assemble nothing yourself. The opening request in Python carries the beta header and the `resumption` field, and no token yet:

```python
import anthropic

client = anthropic.Anthropic()

with client.beta.messages.stream(
    model="claude-opus-5-6",
    max_tokens=32768,
    messages=[{"role": "user", "content": "Write a 20,000-word guide to SQL indexes."}],
    resumption={"type": "enabled"},
    betas=["resumption-2026-10-08"],
) as stream:
    response = stream.get_final_message()
```

**Build from stream events if you call the API without an SDK.** Send `resumption-2026-10-08` in the `anthropic-beta` header and `"resumption": {"type": "enabled"}` in the body. Assemble each response from its events, and apply one filter: a block that closes with `incomplete: true` doesn't belong in `content`.

**On either path, look at your client's timeout.** Some clients cap the duration of a whole request. The API has a server timeout, one of the points where it can pause a turn and issue a token. A whole-request cap should be equal to that server timeout or longer, so that the client is still waiting when the response arrives. The same advice holds when the SDK resumes automatically.